**Q: I was browsing the Zoom Contact Center API's tags and SMS looks tiny. Is it really just one call?**

It is. The SMS tag, which is the group of SMS operations in the Zoom Contact Center API, contains a single operation in the endpoint inventory that ships with the Zoom plugin in Anthropic's knowledge-work-plugins repository:

```
POST /contact_center/sms
```

That request sends an SMS, and its operation ID is `contactCenterSMS`. The path is relative to the base URL `https://api.zoom.us/v2`. Because scope names are defined per operation, look up the exact scopes on the Zoom API Hub operation page before you implement the call.